**Planning bucket layout for Enterprise Frontier Safeguards: one bucket for Transcripts, another for Safety Cases. Will that work?**

That split isn't available. In Enterprise Frontier Safeguards (beta), a single workspace setting, **Safety Case and Transcript storage**, covers both, and Transcripts and Safety Cases go to the same bucket. You also can't choose one without the other, so selecting a bucket for Safety Cases means that Transcripts go there too, and the reverse.

Keep the difference in contents in mind when you plan access. Transcripts are readable copies of your prompts and responses, while Safety Cases hold identifiers and details such as status and policy categories, never the prompts or responses.